After splitting ticket sorting into three consecutive stages, a food-delivery developer notices that complaints about late orders take longer to reach an agent's queue.

Increased latency is the known drawback of hierarchical classification, where intents form a tree and a Claude classifier runs at each level. Multiple classifiers can slow routing, so Anthropic recommends implementing this approach with the fastest model, Haiku. With the Anthropic Python SDK, each stage can call `claude-haiku-5-5`:

```python
import anthropic

client = anthropic.Anthropic()

def run_stage(classification_prompt):
    return client.messages.create(
        model="claude-haiku-5-5",
        max_tokens=2048,
        output_config={"effort": "low"},
        messages=[{"role": "user", "content": classification_prompt}],
    )
```

Here `classification_prompt` is that stage's prompt, including the ticket text. The developer keeps the benefit of the hierarchy, a different and more targeted prompt for each parent path, while using the fastest model at every level.